Most uploads to a freight broker's paperwork assistant need one thing: the text pulled out of a PDF bill of lading. A few need form fields filled in, and the notes for that job are long. The developer wants the common case up front without losing the rare one.

With Agent Skills on Claude Platform, the body of a Skill's `SKILL.md` file can hold quick-start guidance with inline code and then link to a more specialized file bundled in the same Skill directory:

````markdown
# PDF Processing

## Quick start

Use pdfplumber to extract text from PDFs:

```python
import pdfplumber

with pdfplumber.open("document.pdf") as pdf:
    text = pdf.pages[0].extract_text()
```

For advanced form filling, see [FORMS.md](FORMS.md).
````

On a supported model such as `claude-opus-5`, Claude gets the Python snippet when the Skill triggers. The last line is an ordinary Markdown link, and `FORMS.md` loads only as needed.